**Custom tags compared with presentation tools in commerce agents**

Most responses from a commerce agent are UI components, such as a product carousel, an itinerary, a seat map or a chart, so the agent must emit a schema. Anthropic's commerce agents guide of September 2, 2026 weighs two ways to do that. In the first, the model is prompted to emit custom tags that the client parses. In the second, each component is a tool, called a presentation tool: the model calls `present_products`, `present_itinerary` or `present_plan_comparison` with typed arguments, the server validates and enriches the call and emits an event, and the client renders it.

| | Custom tags | Presentation tools |
|---|---|---|
| Reliability | It drops as nested components are added, since the model is less well trained on your markup than on tool calls. | The server validates typed arguments. |
| Definitions | They live in the system prompt, where each new component bloats context and each edit risks regressions. | Each component is its own tool. |
| History | Only your parser can read the stored format. | Calls sit in the messages array in native format and need no re-parsing on reload. |

The guide says tags stop working as the surface grows, while tools are the pattern that has held up. Tools also leave a record of the screen: "the first hotel" can be resolved from the last presentation call's arguments, provided those arguments mirror the rendered layout as ordered rows and carousels and are not a flat list the client rearranges.

The cost is streaming granularity. Every top-level argument buffers on the server for validation, so sub-components arrive in steps even with streaming on, which affects perceived latency. Setting `eager_input_streaming: true` on the tool definition yields a token-level stream, but it skips the buffering and gives up the server-side schema guarantee.